# The anatomy of a compliance review item

Get Review Item, a beta endpoint of the Claude API's Compliance API (`GET /v1/compliance/review/items/{item_id}`), answers a successful request with status 200 and a single JSON object. That object identifies itself with `"type": "compliance_review_item"`, and its remaining top-level fields answer four questions.

*What is it?* `item_id` holds the item's ID, and `details` holds what is particular to this kind of item.

*Whose is it?* `organization_id`, `workspace_id`, `user_profile_id` and `actor` record ownership and attribution. The last three can be null. One form of `actor` is `user_actor`, an object with `user_id` and `email_address`; the other listed forms are `api_actor`, `service_account_actor` and `federated_actor`.

*When?* `created_at` is when Anthropic received the call, and `content_expires_at` is the time by which the item should be read and any needed copy saved. Access can end sooner than that time.

*Why can it be read?* `read_reason` gives the basis. The value `{"type": "safeguards_review"}` states that Anthropic flagged the item for the organization to review.

For a flagged message, `details` has `"type": "message"` and four further fields: `message_id`, `model`, `content` and `content_unavailable_reason`. When `content` is present, its type is `create_message`, and it carries the stored `request` (the `POST /v1/messages` body) and the stored `response`. The two content fields are alternatives: `content` is null when `content_unavailable_reason` is set, and the reason is null when `content` is set.

New types can appear in `actor`, `details`, `content`, `content_unavailable_reason` and `read_reason`, so a client should accept a type that it doesn't know.